Halfway into a retirement toast, a speechwriting app gets a refusal from Claude. The developer would like a second model to carry on from the existing text and wonders how to package it.

Fallback credit, in beta on Claude Platform under the header `fallback-credit-2026-07-01`, makes this the first recovery retry. The partial response becomes a final assistant message, sent to the other model with the refusal's `fallback_credit_token`. The Python code drops `tool_use` blocks and, when the last remaining block is text, trims its trailing whitespace:

```python
blocks = [block for block in response.content if block.type != "tool_use"]
if blocks and blocks[-1].type == "text":
    blocks[-1] = blocks[-1].model_copy(update={"text": blocks[-1].text.rstrip()})
retry_messages = [*messages, {"role": "assistant", "content": blocks}]
```

This retry is skipped when `stop_details.fallback_has_prefill_claim` is `false`, and a 400 error moves recovery on to a simpler retry.